**One server ecosystem across AI providers**

Anyone can reach the same ecosystem of servers that expose tools and data to AI, whether through Claude or another provider's assistant. Anthropic explained why on October 31, 2025: although Claude pioneered adoption, other AI providers had by then taken up the same open-source protocol. That shared standard is the Model Context Protocol (MCP), and it does not work with Claude alone.